**Questions and Answers: Reading the Evaluation Log of the Claude Cookbook RAG Guide**

*What is being evaluated?*
The guide, published July 2, 2024, builds a Retrieval Augmented Generation (RAG) system over the Claude documentation. Its end-to-end evaluation checks final answers. The recorded run used Claude 3 Haiku for generation and Claude 3.5 Sonnet as the judge, and absolute values are expected to differ on current models.

*What does one log entry contain?*
The judge compares a Generated Answer with a Correct Answer. It returns an `<explanation>` and then an `<is_correct>` value, which is either true or false.

*How can progress be followed?*
The log reports running accuracy. One line from the recorded run reads `Processed 70/100 questions. Current Accuracy: 0.7571`.

*What does a passing entry look like?*
One question asked about the advantages of prompt engineering over fine-tuning. The reference named two. Prompt engineering preserves general knowledge, while fine-tuning risks catastrophic forgetting. It also does a better job of helping models understand and use external content such as retrieved documents. The generated answer restated both points in other words and was scored true.

*What does a failing entry look like?*
Another question concerned two steps in preparing an evaluation of Claude. The reference listed developing test cases and reviewing Anthropic's guide to developing test cases. The generated answer got the first step right but gave "build a strong input prompt" as the other.

*Did getting one of the two steps earn partial credit?*
It did not. A required step had been replaced with a different one, and the entry was scored false.